**`TUNNEL_ID`, `TUNNEL_DOMAIN` and the image variables on further installs**

`TUNNEL_ID` and `TUNNEL_DOMAIN` in the `.env` file of a Claude Enterprise MCP tunnel's Docker Compose deployment keep the same values when you make another install of an existing tunnel. `PROXY_IMAGE` and `TUNNEL_CLIENT_IMAGE` give the addresses of the `tunnel-gateway` and `tunnel-client` images. On any install, first or later, those two variables must hold your copies' addresses if you copied the release to a private registry.